Gamma, an AI-powered presentation platform, was initially drawn to Claude for two reasons given in Anthropic's customer story: state of the art performance and a cost-effective price point. Price had become a concern as the company's viral growth continued to scale. Gamma therefore decided to run an A/B test, a side-by-side comparison of two versions, setting Claude 3 Haiku against the large language model solution it already had in place.